SMPs, the standards for mathematical practice, are the sixth and last numbered step in the mathematics sequence of the `k12-lesson-plan-creation` skill (GitHub repository anthropics/k12-teacher-skills). The skill has Claude choose 2–3 of them for the lesson from training knowledge. No call to the Learning Commons Knowledge Graph is needed for this step, although `list_standards_for_mathematical_practice` appears among the graph's available mathematics tools.